**Q: I've set up EFS storage following the Claude Platform instructions before. Same procedure for an end customer on Amazon Bedrock?**

No. On Amazon Bedrock, storage for Enterprise Frontier Safeguards (EFS) is set up through AWS, which replaces the procedure described for Claude Platform. You save the bucket and key on each end customer's Bedrock project, not on your account, using the key's ARN, the bucket's ARN and the ID of the account that owns the bucket:

```bash
aws bedrock put-project-data-retention-storage \
  --project-identifier "$PROJECT_ID" \
  --model-provider anthropic \
  --storage-destination customer_managed \
  --storage-configuration "kmsKeyArn=arn:aws:kms:us-east-1:111122223333:key/1234abcd-12ab-34cd-56ef-1234567890ab,s3BucketArn=arn:aws:s3:::amzn-s3-demo-bucket,s3BucketOwner=111122223333" \
  --region us-east-1
```

A `ConflictException` from AWS means Anthropic's approval hasn't reached AWS yet, so retry in a few minutes.